**Build fails after adding a header to the client**

*Okay, I'm stuck. My C# project built fine until I changed the client line to `new AnthropicClient { ExtraHeaders = headers }`. Is my dictionary the wrong type, or am I missing something else?*

The trouble is where you set the property. In the Anthropic C# SDK, `new AnthropicClient { ExtraHeaders = ... }` does not compile. `ExtraHeaders` belongs to `ClientOptions`, and the options object goes into the constructor. Include `Anthropic.Core` among the file's imports:

```csharp
using System.Collections.Generic;
using Anthropic;
using Anthropic.Core;

var headers = new Dictionary<string, string> { ["anthropic-workspace-id"] = "wrkspc_..." };

AnthropicClient client = new(new ClientOptions { ExtraHeaders = headers });
```

A `Dictionary<string, string>` of header names and values is the right thing to assign. A client built this way attaches those headers to each Claude API request it sends.